**Q: Writing my own retry loop for a helper in anthropic-sdk-typescript. Rules for the delays?**

Two rules apply. The CLAUDE.md contributor guide in anthropics/anthropic-sdk-typescript, the official TypeScript SDK for the Claude API, names "Retry loops that differ from the client" as a common mistake and says what to do about it. First, randomize the delays with `jitter`. Second, cap them, using either `backoff` or `Math.min`. `backoff` is one of the hand-written primitives in `src/internal/utils/`, alongside `async-queue`, `promise`, and `abort`, so it is already available in the repository.